**Q: For a multi-customer deployment of the commerce-agents storefront-mcp-server, I planned to add a user id parameter to each tool so the agent can say who it's shopping for. Is that the intended pattern?**

No. The README for storefront-mcp-server in anthropics/commerce-agents states that "a user id is never a tool argument." The reference server acts for just one customer, named by the environment variable `STOREFRONT_MCP_USER_ID`. A production server, according to the README, derives the customer from the authenticated request instead. It builds a `ShoppingSessionContext` per connection from that customer and keys the executor, the cart and the memory by that identity.